A tech lead finds that agents now produce code faster than her reviewers can read it, and the review queue keeps growing. League, a healthcare company whose agents run coding sessions overnight for an engineer to review the next morning, addressed the same risk. According to Anthropic's Claude Enterprise case study, a principal engineer at League built a Claude-based bot to keep review from becoming the bottleneck. The bot triages every pull request, meaning every proposed code change submitted for review, using two criteria: the scale of the change and the risk. The case study also reports that League's engineers merge roughly two to three times as many pull requests per week as before the Claude rollout.